Claude Enterprise spend alerts reach users as well as admins. Users are notified in the app at 75% and at 95%, and they can request an increase without leaving Claude. The upper threshold differs from the one for admins, who are notified at 75% and 90% of an organization spend limit. Anthropic announced the alerts as part of its analytics and cost controls for Enterprise accounts.